# Glossary: streamed tool use in the Anthropic Python SDK

**Tool runner.** The helper reached through the beta namespace as `client.beta.messages.tool_runner(...)`. It calls the application's Python functions when Claude requests a tool. Passing `stream=True` switches it to streaming mode.

**Eager input streaming.** Delivery of a tool's input while Claude is still generating it. A tool written for the runner opts in through its decorator, `@beta_tool(eager_input_streaming=True)`.

**Per-turn stream.** The object that one pass of `for stream in runner` yields in streaming mode. It covers a single turn. The application reads it event by event and obtains the accumulated message for that turn from `stream.get_final_message()`.

**Consumed runner.** A runner that has already been iterated. It cannot be looped over a second time, so recovery after a failure needs a new runner.

**Mirrored history.** The application's own copy of the conversation, built up during iteration. It is the starting point for a replacement runner, and it has to be kept by hand because the Python runner has no `params` read that would return the history.

**Paused turn.** A turn whose `stop_reason` is `pause_turn`. From `anthropic` 1.1.0 onward the runner resumes such a turn without help, and earlier releases do not.

**Truncated answer.** A text reply that was cut short. The streaming runner treats it as the final message and nothing more.

**Manual loop.** A hand-written loop around `client.messages.stream(...)`, intended only for applications that do without the tool runner and still need per-token streaming with tools. Each user-defined tool in it should carry `"eager_input_streaming": True`. The server then stops validating that tool's input, which makes validation before execution the application's job.